**Our Slack channels are really chatty. If Claude Tag is sitting in them reading everything, aren't we paying for every message it sees?**

You aren't. In Claude Tag, three things bill nothing and count toward no limit: reading a channel or group DM, deciding whether to reply, and giving short replies from what Claude already knows.

Billing starts when Claude begins a working session from the channel. That session is channel work, so it's charged to your organization's usage balance and capped by the spend limit (the monthly cap on how much of the balance Claude Tag can use) plus any per-channel limit. A busy channel that Claude only reads doesn't draw down the balance.